**Rule events for a domain entry**

`ccr_agent_proxy_rule_created`, `ccr_agent_proxy_rule_updated` and `ccr_agent_proxy_rule_deleted` are the Activity Feed events for a Claude Tag Bundle's domain entry being added, changed and deleted. Each holds the entry's `id` in `rule_id`. Bundle credentials trigger the same event names, but an event for a domain entry leaves `injected_credential_id` unset.